**Q: After years of managing people, I suspect that running a team with agents mostly needs the same old habits. Is that Anthropic's view, and where would I start?**

That matches the conclusion of Anthropic's article "Building effective human-agent teams." It says a strong north star (an ambitious guiding goal), clear roles, strong documentation, a shared bar for quality and room to learn from mistakes are healthy team habits known for decades. Agents make it even more important not to skip them. To start building multiplayer agents, the article's term for AI models that work with many humans at the same time, it points readers to agent teams in Claude Code or to Claude Tag.